The developer of a static-site builder marked the theme templates as read-only for her agent, then found one changed anyway. The log shows that a shell command rewrote it.

She runs a self-hosted Managed Agents (beta) sandbox, where the SDK's `AgentToolContext` limits file access. Its `allowed_roots` list extends the area that `read`, `write`, `edit`, `glob` and `grep` may touch beyond the working directory, and `read_only_roots` makes `write` and `edit` refuse paths beneath it. This confinement is a guardrail for those file tools alone. It does not constrain the `bash` tool, so a shell command is unaffected by either list.

Putting the templates in `read_only_roots` still stops changes via `write` and `edit`. Since bash executes on infrastructure she controls, limits on what the shell can modify have to come from her own container or host setup.